**Timeline of an iteration in the skill-creator loop**

Skill-creator is a skill in Anthropic's claude-plugins-official GitHub repository. It directs Claude through rounds of testing and revising a skill, each stored in its own directory. This is the order of events from the end of round N to the end of round N+1.

**The user finishes reviewing round N.** Claude reads `feedback.json`. Its top level carries a `status`, such as `"complete"`, and a `reviews` array. Each entry has three fields:

```json
{"run_id": "eval-0-with_skill", "feedback": "the chart is missing axis labels", "timestamp": "..."}
```

**The viewer is closed.** Once Claude is done with the server that displayed the results, it runs `kill $VIEWER_PID 2>/dev/null`. The variable was set by `VIEWER_PID=$!` when the viewer was launched in the background.

**Claude thinks through the revision.** Skill-creator says thinking time is not the blocker. It suggests writing a draft revision, looking at it anew and improving it, while trying to get into the user's head to understand what they want and need.

**The improvements are applied and the tests rerun.** All test cases go into a new `iteration-<N+1>/` directory, together with the baseline runs used for comparison. A newly created skill is always measured against `without_skill` (no skill), in every iteration. For a skill that already existed, Claude judges whether the user's original version or the previous iteration makes more sense as the baseline.

**The reviewer is launched again.** This time `eval-viewer/generate_review.py` receives `--previous-workspace`, pointing at the previous iteration.

**Claude waits.** When the user says the review is done, Claude reads the new feedback, improves the skill again and repeats the cycle.